A count of 25+ AI providers appears in the Claude marketplace listing for one plugin aimed at multimodal AI applications. Anthropic and OpenAI are among the providers named, together with Gemini, Groq, Bedrock, Together, Fireworks, and Ollama. The plugin that covers integrations with these providers is Pixeltable, which supports work in Pixeltable's declarative table framework.